Shoppers on a greeting-card site watch verses stream in from Claude through a TypeScript backend. The developer gave the backup model a setting of its own, yet streamed retries behave as if it had never been written.

This is expected with client-side fallback, the beta SDK middleware that retries a refused request on listed models. Each item in the list is a fallback entry. In a stream, the TypeScript SDK applies only `model` and `speed` from an entry and ignores its other settings. The C#, Java and Ruby SDKs share this limit.

There are two ways forward. Set the value on the request itself, since a retry sends the original request's settings. Alternatively, turn off streaming for that request so that the entry's setting is applied. For a short verse, the developer may find the second option acceptable.